A freelance web designer has sprained his wrist and wants to say his instructions to Claude Code aloud, pressing as few keys as possible. He also wants a visible sign that the microphone is live.

Voice dictation in the Claude Code CLI has a tap mode that needs only two presses per prompt. Signed in with a Claude.ai account on a machine with a local microphone, he follows these steps:

1. Run `/voice tap` to enable tap mode.
2. With the prompt input empty, tap `Space` to start recording.
3. Speak while the footer shows `● REC · tap to send`.
4. Tap `Space` again to stop.

That footer text is his confirmation that recording is under way. After the second tap, Claude Code inserts the transcript and submits it if it contains three words or more.